Permissions are the primitive where always-on agents carry the most risk, according to Anthropic's guide "Building always-on agents." The reason given is that a run, one period of the agent's work, holds the user's access and by design operates unattended. For each tool call, the agent needs to decide whether to proceed on its own, block the call, or wait for approval. The guide lists three components for this, the same ones other agents use: a credential store, auto mode, and deferred tool calls.